A platform engineer rolled out Claude Code through Microsoft Foundry. His director now wants the total spend, a ceiling on it, and a breakdown by developer, and he isn't sure where to look.

When Claude Code runs on Amazon Bedrock, Google Cloud's Agent Platform, or Microsoft Foundry, usage is billed per token to the organization, and the first two answers sit with the cloud provider. He sees spend in the cloud billing console and caps it with the cloud's own budget controls. The developer breakdown comes from elsewhere: per-user reporting on these platforms uses Claude Code's OpenTelemetry export or an LLM gateway. So he pulls the total from the billing console, sets a budget control for the ceiling, and picks OpenTelemetry or a gateway for the per-developer figures.